**Where exactly does the summary block go in a new thread's messages?**

New to message threads on the Claude API. After threshold compaction (beta), can I put a short `user` note first and the `compaction` block second?

*Answer:* No. The block goes in an `assistant` message with no messages before it:

```json
"messages": [
  { "role": "assistant", "content": [{ "type": "compaction", "content": "Summary of the conversation..." }] },
  { "role": "user", "content": "Where were we?" }
]
```

Also, don't end the request with an `assistant` message containing anything besides the block. If you add recent turns after it, finish with a `user` message. Break either rule and the API might serve the request without storing it, so the next continue request returns a 404 error.